**Writing up an eval audit: tone and structure**

An eval is a set of test cases, a harness that runs them, and a grader that scores the outputs. Teams building on the Claude API use one to decide which model, prompt or configuration is better. An eval audit checks whether that machinery is sound, and it ends in a report to the person who built the eval.

The report has a narrower purpose than auditors often assume. Whoever wrote the eval almost always knows something an outsider does not: a constraint they had to work within, a deadline, or a trade-off they made on purpose. A choice that looks like a mistake from outside may be justified. For that reason the report exists to bring up things that deserve a second look, and it is not a grade on the author's work.

This purpose shapes each finding, which has three parts:

1. what the auditor observed,
2. why it might matter,
3. one concrete change.

Wording follows suit. Openings such as "something worth looking at is...", "you might consider..." or "one thing that can cause trouble here is..." are preferred to "this is wrong". After the three parts are on the table, the eval's owner decides what to do.

Length needs discipline too. A good report is limited to the handful of issues that bear on the decision the owner is making. An auditor who lists every departure from an ideal eval buries the findings that count, and comes across as preachy.

The lower bound on the number of findings is zero. When the checks turn up nothing wrong, that is a valid result and the report should say that things are fine. Concerns should never be manufactured to make the report look substantial.